The SDK v2 quality checklist in the mcp-builder skill (anthropics/skills) has one item for each kind of MCP server transport. For stdio, nothing may write to stdout; the guide notes that stdout carries the protocol and logs to stderr instead:

```typescript
console.error("example-mcp-server running on stdio"); // stderr: stdout carries the protocol
```

For HTTP, servers should keep Host/Origin validation in place, and they should add bearer auth when they are exposed beyond localhost.